**Troubleshooting: every sublease summary from Claude comes back in a different shape**

*What you see.* Your application sends agreements to Claude Opus 5.6 with the instruction "Summarize this contract." The summaries emphasize different details, and downstream code cannot locate the rent terms reliably.

*Where to look.* The prompt gives no direction on content or layout. Claude adapts to many summarization styles, and the prompt's details steer which one you receive.

*Fix the structure.* Use the elements of Anthropic's prompt for consistently structured sublease summaries, in which `details_to_extract_str` is a newline-separated list of the points you want and `text` is the agreement:

```python
prompt = f"""Summarize the following sublease agreement. Focus on these key aspects:

{details_to_extract_str}

Provide the summary in bullet points nested within the XML header for each section. For example:

<parties involved>
- Sublessor: [Name]
// Add more details as needed
</parties involved>

If any information is not explicitly stated in the document, note it as "Not specified". Do not preamble.

Sublease agreement text:
{text}
"""
```

The prompt opens with the details to extract, shows the bullet-and-tag format by example, and puts the document last. Two short instructions handle edge cases: anything the agreement does not explicitly state is marked "Not specified", and no introductory text should precede the summary.

*Fix the parsing.* Once each part of the summary sits inside its own tags, a post-processing step can extract it, and all summaries follow one pattern that you can tailor to your use case.

*Fix the tone.* If the layout is now right but the style is wrong, edit the prompt again. You can ask for more or less verbosity, more or less technical terminology, or a higher-level or lower-level view of the document.